**What does a name with a colon in an Agent Skill's instructions mean for review?**

*While auditing a Skill I keep seeing tool names written as one word, a colon, then another word. Should I flag these?*

Yes. That shape is how an Agent Skill's instructions refer to MCP tools, with the MCP server's name first and the tool's name second:

```
ServerName:tool_name
```

In the enterprise risk tier assessment, MCP server references carry a High concern level. The reason is reach: such a reference extends access beyond the Skill itself, so the files in the Skill directory no longer mark the limit of what it can touch. Include each reference in the list of tools and commands that the Skill tells Claude to run, and weigh it before approving deployment.